The Synthflow connector lets a user organize knowledge bases for Synthflow's AI voice agents from an AI assistant. Its Claude marketplace listing includes these seven knowledge base tools:

```
create_knowledge_base
delete_knowledge_base
add_knowledge_base_files
add_knowledge_base_item
delete_knowledge_base_items
attach_knowledge_base_to_agent
detach_knowledge_base_from_agent
```

Going by their names, the tools cover the knowledge base as a whole, the files and items inside it, and its connection to a voice agent.